**Not approved**, like **Testing** and **In review**, is a status in which edits to a Linked billing app (Claude Platform OAuth, beta) save without a confirmation dialog box and leave the status as it was. A live app whose change is in review follows the same flow. Edit the name or homepage on the **Appearance** tab, or redirect URIs on the **Settings** tab, and click **Save changes**. If a review is running, Anthropic reviews the edited app in place of the earlier submission, and the edit needs already-proven domains.